**How to manage locations with the Zoom Rooms API**

These steps use endpoints listed in `rooms.md`, the Zoom Rooms reference in the rest-api skill of the Zoom plugin (repository anthropics/knowledge-work-plugins). Paths go after `https://api.zoom.us/v2`, and each name in parentheses is the operation ID that Zoom's OpenAPI document assigns to the call.

1. **See what exists.** Call `GET /rooms/locations` (`listZRLocations`) to list Zoom Room locations.
2. **Review the structure.** Call `GET /rooms/locations/structure` (`getZRLocationStructure`) to read the location structure. To change it, send `PUT /rooms/locations/structure` (`updateZoomRoomsLocationStructure`).
3. **Add a location.** Send `POST /rooms/locations` (`addAZRLocation`).
4. **Work on one location.** The path `/rooms/locations/{locationId}` takes three methods. Use `GET` to fetch the location profile (`getZRLocationProfile`), `PATCH` to update that profile (`updateZRLocationProfile`), and `DELETE` to remove the location (`deleteAZRLocation`).
5. **Move it under a different parent.** Send `PUT /rooms/locations/{locationId}/location` (`changeParentLocation`) to change the parent location assigned to it.

```
GET    /rooms/locations
POST   /rooms/locations
GET    /rooms/locations/structure
PUT    /rooms/locations/structure
GET    /rooms/locations/{locationId}
PATCH  /rooms/locations/{locationId}
DELETE /rooms/locations/{locationId}
PUT    /rooms/locations/{locationId}/location
```

Two of these writes use `PUT`: the structure update and the parent change. The profile update uses `PATCH`. Before building, look up each operation's scopes on its Zoom API Hub page, because scope names are set per operation.